**Questions and answers: how much work do developers hand to AI?**

These answers draw on Anthropic's article of January 21, 2026, "Eight trends defining how software gets built in 2026."

**How much of their work do developers do with AI?**
Roughly 60%, according to research from Anthropic's Societal Impacts team that the article cited.

**How much can they hand over completely?**
Far less. In the same research, developers reported that they could "fully delegate" only 0-20% of tasks. The two figures measure different things: the first is the share of work in which AI is used, and the second is the share of tasks that developers said they could delegate entirely.

**Are leading organizations taking engineers out of the process?**
Anthropic argued that they are not. The article stated: "The organizations pulling ahead aren't removing engineers from the loop, they're making engineer expertise count where it matters most."

**What gains did Anthropic report from organizations working this way?**
One example was TELUS. According to the article, TELUS teams created over 13,000 custom AI solutions while shipping engineering code 30% faster, and they saved over 500,000 hours in total. Anthropic listed TELUS among organizations balancing agent autonomy with human oversight in order to ship faster without sacrificing quality.